**MCP resources**

Resources are a server feature of the Model Context Protocol (MCP) that gives structured access to information. A resource can expose data from files, APIs, databases, or any other source that an AI needs in order to understand context. The AI application retrieves the resource and supplies it to the model as context. In a travel planning scenario, resources could include calendar data, travel documents, travel preferences, past itineraries and a weather forecast.